A build engineer has a nightly script that calls Claude Code non-interactively, plus several custom agents whose definition files name a model. He wants to learn early if any model he asks for is on its way out or has been swapped for a newer one.

Claude Code 2.1.183 (June 19, 2026) added a warning for exactly that. It appears when the requested model is deprecated or is automatically updated to a newer model. In print mode, the non-interactive mode started with `-p`, the warning is written to stderr. The release also extended it to models set in agent frontmatter, so his agent definitions are covered along with the main request.

Because print mode puts the warning on stderr, his script needs to keep or log that stream. A job that captures only stdout and discards stderr would hide the message.